**mTLS or bearer for the token callback, and how do the files reach the pod? Self-hosted Claude Managed Agents on Kubernetes.**

Either works. Under the `oauth_exchange` supplier, `assertion.auth` sets how the server authenticates to the callback that you build. Choose one form:

```yaml
auth: { type: mtls, cert_file: /etc/callback/client.pem, key_file: /etc/callback/client.key }
```

```yaml
auth: { type: bearer_file, token_file: /etc/callback/token }
```

The first presents a client certificate. The second sends a bearer token that the server reads from a file.

On Kubernetes, put the certificate files and any client secret in a Secret, and name that Secret in the chart's `server.extensionFiles.secretName`. Then change `cert_file`, `key_file`, and `secret_file` so that they point at their paths under `/run/cma-server/extension-files/`.